**The goal of Claude Code in Action**

Claude Code in Action sets a concrete end point for its learners. By the end of this Claude Academy course, a developer should be able to point Claude Code at hours of work, walk away, and check what it did with confidence. The route there includes scoping and steering long sessions, writing instructions Claude follows, enforcing rules that cannot be skipped, and verifying unwatched results.